Forty sample emails serve two jobs for the developer of a wedding-venue inquiry responder built on the Claude API. He reads their failures to decide what to edit, and he scores the app on the same forty. The score is now nearly perfect, yet new inquiries still get clumsy replies.

This is a key pitfall that the `/claude-api hillclimb` workflow warns against: fooling yourself by tuning on the same cases you score on. Hill-climbing means repeatedly running a fixed eval, reading failures and changing the codebase. Edits shaped around particular emails can raise the score on those emails without showing that the responder got better in general.

The workflow judges success on a test set instead of on the cases read while iterating. His result is the test-set score's change from the starting point, not his progress on the forty emails he studied.